**A warning about a command with a space in it**

A bootcamp student, Mei, set Claude Code to run her script after file changes. She wrote `"command": "node script.js"` together with `"args": ["--fix"]`. Claude Code logged a warning, and the script didn't start.

Setting `args` puts a command hook in exec form, where Claude Code spawns the program directly with no shell. In that form `command` is the executable name or path only. A bare name that has no path separator but contains whitespace triggers the warning, because the spawn will fail: no executable is called `node script.js`. The extra tokens belong in `args`:

```json
{
  "type": "command",
  "command": "node",
  "args": ["script.js", "--fix"]
}
```

Spaces in an absolute path are fine. `C:\Program Files\nodejs\node.exe` is one valid executable and doesn't trigger the warning.